`client.files` is the entry point to the Claude Files API in the Anthropic Python SDK. The Files API, which uploads files for use in Messages API requests, has left beta, so calls through `client.files` need no beta header. This works on SDK version 0.124.0 or later. Code written earlier that still sends the `files-api-2025-04-14` header can be moved off it.

```python
import anthropic
from pathlib import Path

client = anthropic.Anthropic()
uploaded = client.files.upload(file=Path("report.pdf"))
```